**Giving prompt examples a clear structure**

A prompt for Claude that includes examples holds several kinds of text: instructions, sample inputs and sample answers. Each example should be clearly structured so that its input and its answer are marked as such. Wrapping each part in its own opening and closing tag accomplishes that, as in this pair from a tweet sentiment prompt:

```
<sample_input>
Oh yeah, I really needed a flight delay tonight! Excellent!
</sample_input>
<ideal_output>
Negative
</ideal_output>
```

The recommended device is XML tags, for instance `<sample_input>` around the example input and `<ideal_output>` around the example answer.